**How to Set Up and Retrieve Data for an Investment Memo in Claude**

These steps prepare Claude to write an investment memo on a public company, with Microsoft as the example. They assume that the Daloopa and S&P Global integrations are already enabled. Each provider may require its own subscription or API key.

**1. Create a project for the analysis.** The project is the workspace that maintains context and organization as the work proceeds.

**2. Upload reference documents.** Previous analyses and style guides are typical choices.

**3. Retrieve the fundamentals.** Name the integration, the metrics and the period in the prompt:

```
Using Daloopa, retrieve Microsoft's revenue, operating margins, and free cash flow for the last 12 quarters. Also pull segment revenue breakdowns for the same period.
```

These metrics support an assessment of operational performance and cash generation. The segment breakdown shows which business units drive growth and profitability.

**4. Retrieve the competitive picture.** Switch providers for peers and relationships:

```
Using S&P Global data, identify Microsoft's main competitors from SEC filings and retrieve their revenue growth and operating margins for comparison. Also pull Microsoft's key business relationships including major customers and strategic partners.
```

The two retrievals do different jobs. Daloopa supplies the raw financial data, and S&P Global adds competitive positioning through peer comparisons and a map of business relationships. Together they give Claude both quantitative metrics and competitive context for the analysis and the memo that follow.